**What the aliases `sc`, `sq` and `np` stand for**

Code in the DestVI and resolVI workflows of Anthropic's bio-research plugin calls functions such as `sc.read_visium` to load data and `sq.pl.spatial_scatter` to plot results. Those prefixes come from the prerequisite imports in the plugin's scvi-tools skill: `sc` is scanpy, `sq` is squidpy and `np` is numpy. The fourth required library, which supplies the models themselves, is imported without an alias as `scvi`.

```python
import scvi
import scanpy as sc
import squidpy as sq
import numpy as np
```